**Checking whether spans are reaching a collector**

To find out whether the Claude API is delivering spans to an OpenTelemetry collector, read the recent results on the telemetry destination registered for it. A timestamp in `last_success_at` marks the newest delivery that worked, and null there means none has succeeded yet. A message in `last_error`, dated by `last_error_at`, describes the newest failure, while null in those two means nothing has failed so far. All three fields sit on the `TelemetryDestination` object under `delivery_health.traces`.